**Deciding which customer segment to focus on**

Persona research becomes a product decision when a team picks one customer group to prioritize and knows what to change for it. After Claude finishes a customer persona analysis, the team can continue the conversation and have Claude weigh the segments by how much revenue an improved product experience could bring. Claude can then walk through the concrete changes that would improve that group's experience and increase the value it gets. This step is the follow-up prompt for identifying the biggest revenue opportunity.